A freelance programmer named Oskar is comfortable sending single requests to Claude on Amazon Bedrock. Now he is curious about Claude taking on longer jobs, such as working in a codebase, tracking down bugs or operating a computer.

"Agents", the last teaching section of the Claude Academy course Claude with Amazon Bedrock, is where these topics appear. Its first lessons are Claude Code in action, Enhancements with MCP servers (MCP stands for Model Context Protocol), Parallelizing Claude Code and Automated debugging. Two lessons follow on Computer Use: Computer Use and How Computer Use works. The section finishes with Qualities of agents. Oskar will find it directly after the Model Context Protocol section and just before the final assessment quiz.